A mobile developer installs a plugin that adds a tool, and the registration is refused on her work laptop. She asks the IT team, who say their list of permitted MCP servers is currently empty.

An empty list is enough. At the `tool.register` event, Claude Code's sec-default mod refuses a `user`-tier caller by name while managed settings hold `allowedMcpServers`, set at all, empty included. The `user` tier is where the plugins a person installs sit. A caller in the organization's own `prepend` or `append` tier is treated differently: it continues past the user tier.

The failure path keeps the same split. If the mod's hook fails before it passes the call on, a `user`-tier caller is refused and every other caller continues past the user tier.